The head of IT at a grocery cooperative hears AI proposals from buyers, store managers and the marketing team. Everyone wants to start at once, and he needs to know what should come first and what can wait.

The Enterprise AI Transformation Guide for Retail, published by Anthropic, gives an order in three parts. First, lay the foundation with stakeholder alignment and governance, which means getting the people involved to agree and setting the rules for oversight. Second, launch strategic pilots, or trial projects, that are designed for quick, impactful wins. Third, scale what works while building organizational capability.

Following that sequence, he would bring the three teams into agreement and settle governance before choosing pilots. He would then expand the pilots that proved themselves while developing the cooperative's own ability to run them.